**A portfolio view of what is in trouble**

The head of product at a design agency, Wen, asks a developer for a weekly overview of every Linear project: what phase it is in and whether it is on course. The developer's first draft reads a plain string field named `state`.

On the `Project` type that string `state` field is deprecated. The linear-api skill reference in Anthropic's claude-tag-plugins repository says to use `status`, which the Linear GraphQL API returns with a `name` and a `type`:

```graphql
{ projects(first: 50) { nodes { name status { name type } health } } }
```

The phase, `status.type`, is one of `backlog`, `planned`, `started`, `paused`, `completed` or `canceled`. Whether a project is on course is a separate field, `health`, with the values `onTrack`, `atRisk` and `offTrack`. Wen's overview needs both, one column for phase and one for health.